Staying inside a familiar framework's API while using Claude is possible in two cases. Developers who write against the OpenAI SDK surface can rely on Anthropic's OpenAI SDK compatibility. Swift developers who use Apple's `LanguageModelSession` API can add Anthropic's Apple Foundation Models package. One caution covers both options: they expose Claude through the other framework's API surface, so they are not general-purpose Messages API clients.